A newly hired office manager at a landscaping company has been asked to read the owner's business report, and he wants to know how it is laid out before he opens it.

The report is the Business Pulse, produced by the business-pulse skill in Anthropic's Small Business plugin, and its output template fixes the layout. It opens with a dated title, `# Business Pulse — {{Day, Month Date, Year}}`, where the double braces mark placeholders to be replaced with computed values. Next comes an overall status of 🟢, 🟡 or 🔴 with a one-line summary, such as "Cash healthy, one overdue invoice needs attention."

The sections then run in this order:

1. TL;DR
2. Cash & Finance
3. Revenue & Sales
4. Pipeline
5. This Week
6. Watch List
7. #1 Priority
8. Appendix